The `hooks` key in a Claude Code settings file is a single object, and every event name is a key inside it. When the file already has `hooks`, add a new event such as `Notification` as a sibling of the existing event keys, and do not replace the whole object. Here `Notification` (using macOS `osascript`) sits next to an existing `PostToolUse`:

```json
{
  "hooks": {
    "PostToolUse": [
      {
        "matcher": "Edit|Write",
        "hooks": [{ "type": "command", "command": "f=$(jq -r '.tool_input.file_path') && npx prettier --write --ignore-unknown \"$f\"" }]
      }
    ],
    "Notification": [
      {
        "matcher": "",
        "hooks": [{ "type": "command", "command": "osascript -e 'display notification \"Claude Code needs your attention\" with title \"Claude Code\"'" }]
      }
    ]
  }
}
```